The browser use toolset, `browser_toolset_20260801`, is added to a Claude API `tools` array by its type, with no `name` field.

```json
{
  "tools": [{ "type": "browser_toolset_20260801" }]
}
```

Individual member tools, the page-aware tools such as `find` and `read_page` that the toolset contains, are turned off through the entry's `configs` field. The computer use toolset follows the same two conventions.